# Troubleshooting Claude Code's OpenTelemetry export

Start Claude Code with `claude --debug-file <path>` and read the log it writes. Failures from the exporters you configured appear as `[3P telemetry]` errors, where 3P means third-party.

**A gRPC collector receives nothing.** Check whether `OTEL_EXPORTER_OTLP_PROTOCOL` is set. On Claude Code v2.1.323 or later, leaving it unset with a valid `http://` or `https://` endpoint selects `http/protobuf`. An address like `http://localhost:4317` that speaks gRPC needs this:

```bash
export OTEL_EXPORTER_OTLP_PROTOCOL=grpc
```

**Logs reach the collector but metrics go elsewhere, or the reverse.** A per-signal variable may be set. `OTEL_EXPORTER_OTLP_METRICS_ENDPOINT`, `OTEL_EXPORTER_OTLP_METRICS_PROTOCOL`, `OTEL_EXPORTER_OTLP_LOGS_ENDPOINT` and `OTEL_EXPORTER_OTLP_LOGS_PROTOCOL` each win over the general endpoint or protocol for their own signal. Typical endpoint values are `http://localhost:4318/v1/metrics` and `http://localhost:4318/v1/logs`. On v2.1.217 or later, a general endpoint or protocol in managed settings removes the developer-set per-signal versions.

**The backend expects cumulative metrics.** Claude Code's temporality preference is `delta` unless you change it:

```bash
export OTEL_EXPORTER_OTLP_METRICS_TEMPORALITY_PREFERENCE=cumulative
```

**The `tool.output` span event has no tool content.** That content is off by default. It needs `OTEL_LOG_TOOL_CONTENT=1`, and the variable requires tracing. Tool content in span attributes has separate gates. Whatever is logged gets cut at the content limit, 60 KB by default.

**Content is cut shorter than the limit you configured.** `CLAUDE_CODE_OTEL_CONTENT_MAX_LENGTH` is not the only ceiling. If `OTEL_ATTRIBUTE_VALUE_LENGTH_LIMIT`, or one of its logrecord and span variants, holds a smaller number, Claude Code truncates at that number. It does so to keep the `[TRUNCATED ...]` marker inside the OpenTelemetry SDK's attribute limit.